# Field reference: the custom tool result event in Claude Managed Agents (TypeScript SDK)

A custom tool in Claude Managed Agents is one that your client executes. The session requests it with an `agent.custom_tool_use` event, and your code hands the output back as a `user.custom_tool_result` event. The call lives under the SDK's `client.beta` namespace:

```typescript
await client.beta.sessions.events.send(
  session.id,
  {
    events: [
      {
        type: "user.custom_tool_result",
        custom_tool_use_id: "sevt_abc123",
        content: [{ type: "text", text: "All 42 tests passed." }],
      },
    ],
  },
);
```

| Part | What goes there |
|---|---|
| First argument | The session ID. |
| Second argument | An object with an `events` array, used even when only one event is sent. |
| `type` | The string `"user.custom_tool_result"`. |
| `custom_tool_use_id` | The `id` of the `agent.custom_tool_use` event being answered, a session event ID such as `sevt_abc123`. |
| `content` | An array of blocks. Text output is wrapped as `{ type: "text", text: ... }` rather than passed as a bare string. |

**When this event is the whole reply.** Each custom tool call carries an `evaluated_permission` value. If that value is `"allow"`, nobody needs to be consulted: the client runs the tool and sends this one event.

**A related field with a different name.** Calls marked `"ask"` first need a `user.tool_confirmation` event. It points to the same `agent.custom_tool_use` event `id`, but the field is named `tool_use_id` there, without the `custom_` prefix. The confirmation travels through the same `client.beta.sessions.events.send` method and is also placed inside an `events` array.